**Defining a type for a fallback entry. What keys does it need to allow?**

Five keys: `model`, `max_tokens`, `output_config`, `speed` and `thinking`. Those are the only fields that an entry in `fallbacks` can set under server-side fallback, the beta enabled by the header `server-side-fallback-2026-07-01`. Don't reuse your full request type for entries, because a field that only the request can set makes the API return a 400 `invalid_request_error`:

```text
fallbacks.{index}: '{field}' is not a supported field. Supported: model, max_tokens, output_config, speed, thinking.
```

In the message, `{index}` points to the offending entry and `{field}` names the key. Delete that key from the entry.